Hana, a product manager for an online music-lesson app, is writing acceptance criteria for the Android call screen and wonders whether a student who refuses camera or microphone access needs a requirement of their own. The Zoom plugin for Claude (partner-built, in anthropics/knowledge-work-plugins) addresses this in the notes to its Android Video SDK session join pattern: "Keep camera/mic permissions and denial handling explicit."

The advice covers two things, the permissions themselves and what the app does when one is denied. It matters because the plugin's sample function, `joinVideoSession`, contains no permission code, yet it ends by starting both kinds of media:

```kotlin
videoHelper.startVideo()
audioHelper.startAudio()
```

An app based on that sample therefore needs permission handling added. Hana writes one criterion for camera and microphone permissions and another for the case where the student denies them.